An issue marked 🔴 or 🟠 in an IP clause review memo cannot go out without specific replacement language attached. Nor is it enough to have read each clause on its own, since the review must also have tested whether the clauses are consistent with each other. These two requirements appear among the quality checks that precede delivery in ip-clause-review, the IP clause skill in the ip-legal plugin of Anthropic's claude-for-legal repository.